During a design meeting for a greenhouse monitoring dashboard, one engineer argues against adopting the Anthropic C# SDK. His fear is that the day the team needs a part of the Claude API without a matching C# class, everyone will have to drop the library and write HTTP code by hand.

That fear doesn't match how the SDK is built. Its types exist to make the documented Claude API convenient to use: for example, `client.Messages.Create` takes a `MessageCreateParams` and returns `Task<Message>`. Those types aren't the limit of what the library reaches, though. The Anthropic C# SDK also supports working with parts of the API that are undocumented or that it doesn't yet support. The greenhouse team can use the typed classes for everyday documented calls and remain on the same SDK when a need falls outside them.